# How the claude-api skill chooses documentation for a project

The `claude-api` skill is an open-source Agent Skill that gives Claude reference material for building on the Messages API and on Claude Managed Agents (beta), Anthropic's hosted surface for stateful agents. It ships inside Claude Code, so a developer working there has nothing to install. The skill switches on by itself when you ask Claude for help building something with the Claude API, or when the project already imports an Anthropic SDK. Typing `/claude-api` invokes it directly.

Once active, the skill works out the project's language by examining its files. A `requirements.txt` points to Python, a `tsconfig.json` to TypeScript, and a `go.mod` to Go. The skill then loads the documentation for that language. A repository that mixes languages gives no single answer, so Claude asks which one applies.

What the skill can load depends on the language. For Python, TypeScript, C#, Go, Java, PHP and Ruby it covers three things: the Messages API SDK, the tool runner (beta), and Managed Agents (beta). cURL is the eighth supported option. It has coverage for the Messages API and for Managed Agents (beta), while the tool runner does not apply to it.

Rust, Swift and C++ are unsupported languages. A developer working in one of them still gets help, because the skill supplies cURL and raw HTTP examples in place of language-specific SDK documentation.